The attachment `kind` decides how the claude-api skill's full eval viewer, `build-report.mjs`, displays an artifact from a Claude app's eval. Kinds `image` and `svg` render inline. Kind `html` goes in a sandboxed scrollable iframe, and `pdf` uses the browser's native viewer. Both `json` and `text` appear in a `<pre>` element. Anything else, such as a docx or pptx under the kind `file`, becomes a download chip. Each attachment has a Hide/Show toggle.